An organization that already deploys Claude Code managed settings on Windows can have Claude Code running in WSL pick up that same policy. The instruction is placed on the Windows side, either in a file under `C:\Program Files\ClaudeCode` or in the HKLM registry. The key to set there is `wslInheritsWindowsSettings`, which developers can't activate from their own user or project settings.